**A recovery notice for a failure you never heard about**

Your logs show that a customer-owned storage bucket recovered, yet they hold no record of it failing. With Claude API organization webhooks (beta), that sequence is possible, and so are back-to-back `external_storage.failed` events with nothing in between, since either kind of storage event might not reach you. When the recovery notice does come, it generally follows within minutes of the next passing run of Anthropic's daily check. Its event type is `external_storage.recovered`.